A Managed Agents session budget on Claude Platform is a hard dollar stop, and a workspace spend limit is the last backstop for an entire workspace. Each limits how much damage runaway spending can do, and neither lowers the cost of an individual task. One gap matters: on the Default Workspace, the workspace limit can miss some usage, Managed Agents sessions among it. The organization's spend limit covers that usage.